**Needs changes (plugin bundle status)**

**Needs changes** appears on a plugin bundle in the Claude directory's developer portal in two situations: the newest version didn't pass, or the scanner couldn't fetch or accept the plugin. The plugin's page names what to change. This status is waiting on the developer, who acts next by pushing a fix and resubmitting.